Whether Cowork can use a local Model Context Protocol (MCP) server depends on where the session runs. A session on your own device has access, while one in the cloud does not, and neither does claude.ai. The servers in question are the ones set up in Claude Desktop through `claude_desktop_config.json`. They communicate over your local network and shouldn't be confused with custom connectors, the separate mechanism whose connections to remote MCP servers start from Anthropic's servers.